**Troubleshooting: the confusion matrix looks like random noise**

*Applies to:* Python evaluation code modeled on the Claude Cookbook guide "Classification with Claude" (May 19, 2024).

**Symptom.** Counts are scattered across the whole confusion matrix. Correct predictions sit on the diagonal, so scatter is the pattern of a random classifier. A structured classifier should show a much stronger diagonal.

**Check 1: predictions stay aligned with their tickets.** Concurrent calls are collected as they complete, so appending results to a list can pair a prediction with the wrong expected label. The guide avoids this by recording each ticket's index and writing into a list of fixed length. Here `X` holds the ticket texts, `classifier` labels one ticket, and `batch_size` is the number of concurrent requests.

```python
results = [None] * len(X)
with concurrent.futures.ThreadPoolExecutor(max_workers=batch_size) as executor:
    future_to_index = {executor.submit(classifier, x): i for i, x in enumerate(X)}
    for future in concurrent.futures.as_completed(future_to_index):
        results[future_to_index[future]] = future.result()
```

**Check 2: inputs, answers and labels are built as intended.** Ticket texts and expected labels should come from the same list of test dictionaries, and both should have 68 entries. The category list comes from the training DataFrame.

```python
labels = list(set(train_df["label"].unique()))
X_test = [example["text"] for example in data["test"]]
y_test = [example["label"] for example in data["test"]]
print(len(X_test), len(y_test))  # 68 68
```

**Check 3: the axes are read the right way round.** The guide's matplotlib function `plot_confusion_matrix(cm, labels)` puts predicted labels on the x-axis and true labels on the y-axis.

**If all three checks pass,** treat the off-diagonal cells as real errors. They show which categories are being confused with each other and where the classifier struggles.